Someone reports that a board-game rules helper gave a strange ruling about trading cards. The developer of the C# app already traces its Claude API calls and would like the content of an exchange kept in the trace, instead of in the text file she has been appending to by hand.

The Anthropic C# SDK's OpenTelemetry tracing has a content mode for this. Setting it to `OpenTelemetryContentMode.Content` makes the client record content in its traces. The type comes from the `Anthropic.Core` namespace, and the value is assigned when the client is created, nested under `OpenTelemetry` and `Traces`:

```csharp
using Anthropic;
using Anthropic.Core;

AnthropicClient client = new()
{
    OpenTelemetry = new() { Traces = new() { ContentMode = OpenTelemetryContentMode.Content } },
};
```

The spans, meaning the individual trace records, reach any tracer provider that has called `AddSource("com.anthropic.sdk.csharp*")`.